**My estimate says we must rewrite every Messages API call when we leave the Anthropic managed Google Cloud offering for the Google managed one. Too pessimistic?**

For SDK code, yes. Once the client is replaced, Messages API calls stay as they are on Claude Models on Google Cloud (Google managed), with two exceptions. Features that the Google managed offering doesn't support need attention, and so do the IDs of models earlier than Claude 4.6. In those IDs, `@` replaces the hyphen before the snapshot date, so Claude Haiku 4.5 changes from `claude-haiku-4-5-20251001` to `claude-haiku-4-5@20251001`.

Keep time in the estimate for anything written with cURL. A cURL request that targeted Claude Models on Google Cloud (Anthropic managed) needs a new URL, new headers, and a new body.